At a parts manufacturer, every outbound connection passes through a corporate gateway. An engineer is deploying containers so staff can query a maintenance-log server from claude.ai, and she has to tell the right ones about that gateway.

For an MCP tunnel in Claude Enterprise on Docker Compose, a network with a forward proxy requires `HTTPS_PROXY` on two services in `docker-compose.yaml`. The `tunnel-client` service has an `environment` key already, so she adds a line to it:

```yaml
    environment:
      TUNNEL_ID: ${TUNNEL_ID:?}
      HTTPS_PROXY: http://proxy.example.corp:3128
```

The `setup` service has no such key, so she creates one:

```yaml
    environment:
      HTTPS_PROXY: http://proxy.example.corp:3128
```

An engineer who deleted the `setup` service in order to use their own server certificate skips the second edit. On networks without a forward proxy, neither change is made.